Nobody at a subtitle-translation company remembers who chose the Claude model in its config file, or why. The team has a scored set of test clips, but no one has compared model settings on it.

A Claude API cost profile records this from the code: which model is used, which `effort` level, and whether either was ever swept against an eval. A sweep means trying several values on a test set such as those clips. The profile also notes whether the model is a generation or two behind the current one in its tier, because moving up to the current model is a cost lever.

Spend is judged per completed task, and a model with a higher sticker price can be cheaper if it finishes in fewer turns. Model and `effort` are tradeoffs, so they are changed after the free wins, one change at a time against the eval.